A DAO contributor manages treasury wallets spread over several chains, among them Scroll, Berachain and Tron. Before running a balance check, he wants to know which of them will be covered.

The `tres-asset-balance-validation` skill in the TRES Finance plugin for Claude Code, which validates TRES balances against DeBank, lists the EVM platforms it supports: Ethereum, Arbitrum, Optimism, Polygon, Base, Avalanche, Binance, Gnosis Chain, zkSync, Fantom, Celo, Berachain, Linea, Scroll, Sonic and HyperEVM.

His Scroll and Berachain wallets are on supported platforms. They will be validated provided they have a `0x...` address, have `isExchange: false` and hold asset balances. The Tron wallet will be skipped, because the skill classifies Tron as non-EVM and supports only EVM-compatible wallets.